**Sending a complete `401` challenge from a C# MCP server**

A useful `401` from a Model Context Protocol (MCP) server names the needed scope and links to the Protected Resource Metadata (PRM) document:

```
WWW-Authenticate: Bearer scope="mcp:tools", resource_metadata="<PRM URL>"
```

The challenge that the MCP C# SDK produces lacks the `scope` part and may carry an incorrect `resource_metadata` URL when a proxy sits in front. Build the header yourself, inserting `error="invalid_token"` when a token failed authentication, in the `JwtBearerEvents.OnChallenge` handler, with the PRM URL stored in `resourceMetadataUrl`:

```csharp
OnChallenge = context =>
{
    context.HandleResponse();
    var error = context.AuthenticateFailure is null ? "" : "error=\"invalid_token\", ";
    context.Response.StatusCode = StatusCodes.Status401Unauthorized;
    context.Response.Headers.WWWAuthenticate =
        $"Bearer {error}scope=\"mcp:tools\", resource_metadata=\"{resourceMetadataUrl}\"";
    return Task.CompletedTask;
},
```